**Whole-slide images through the Owkin connector**

The Owkin connector lets Claude retrieve whole-slide images directly within the chat interface. Seeing the slide helps researchers build confidence in the output of Pathology Explorer, the Owkin AI agent that analyzes H&E slides from the TCGA database. An example prompt is: "Find the slide the most enriched in eosinophils from cohort TCGA_BRCA and plot it."